**Worked example: one client meeting with Claude for Financial Advisors**

Anthropic illustrates its Claude for Financial Advisors plugin with an advisor who has a quarterly check-in the next morning. The advisor sends one prompt that begins with the `/pre-meeting` command:

```
/pre-meeting the Ostrelbys, Q3 check-in, tomorrow at 10am. Pull their record and open tasks from Wealthbox, performance from Addepar and the plan snapshot from MoneyGuide.
```

The prompt names the household, the meeting and its time, then assigns a system to each kind of information. Wealthbox supplies the client record and open tasks, Addepar supplies performance, and MoneyGuide supplies the snapshot of the financial plan.

**Before the meeting.** Claude gathers the client record, open items, portfolio and plan snapshot from the connected systems and combines them into a single prep document. Anthropic says the document can be read in 10 minutes.

**After the meeting.** The follow-up workflow converts the meeting into three outputs: a note for the firm's CRM (customer relationship management) system, the follow-ups that the advisor committed to, and the opportunities that Claude heard. The advisor gives one approval, and Claude then writes the approved material to the CRM.

**What waits and what is excluded.** According to Anthropic, notes, emails and CRM updates are drafted and held until the advisor approves them, so the note about the Ostrelbys does not reach the CRM before that approval. Anthropic also states that Claude does not place trades or move money.